# Sample incident review: a sublabeled spreadsheet was allowed

*This is an invented scenario for teams that run Inference hooks on Claude Enterprise with file checks, which are in beta. The team's AI security server returns an allow or deny verdict for each file frame, the message that describes an upload.*

**What happened.** The team wanted to refuse uploads under one Microsoft Purview sensitivity label and its sublabels. A member uploaded an Excel workbook marked with a sublabel, and the server allowed it.

**What the frame showed.** The field `file.sensitivity_labels.type` was `found`, and `labels` held one entry. Its `label_id` matched nothing in the server's list of blocked GUIDs.

**Cause.** The list held only the parent label's GUID. A file names just the label that was applied to it, so the sublabel needed its own entry.

**Contributing factors.**
- The team followed the **Turn on file checks (beta)** setup step and added its rule, but never uploaded files that the organization itself had labeled. That test belongs before anyone depends on the rule.
- The rule treated "no match" as proof of a clean file. `labels` carries up to 16 entries and can be incomplete or empty.

**Corrective actions.**
1. Add every sublabel GUID, using Microsoft's guide "Create and configure sensitivity labels and their policies" to list them.
2. Send an empty `labels` list to the policy for unlabeled files.
3. Retest with files that carry each label and sublabel.
4. Stop allowing files solely because no label turned up.

**Remaining risk.** The corrected rule would have stopped this accidental upload. It won't stop a determined member, since a label is merely text inside the file, and anyone able to edit the file can change or delete it.